Around 420 test suites are run against every model that Eve Legal uses on its platform for plaintiff law firms. The purpose is to judge model candidates before adopting them. Co-founder and Chief Product Officer Matt Noe told Anthropic, for its customer case study, that the company will move forward on a model only once it has confidence in the benchmarks. Eve keeps this collection of suites as a proprietary benchmark and calls it PlaintiffBench.